`event.text_delta()` reads the chunk of text carried by a stream event in the Anthropic Rust SDK, which is in beta. It returns an `Option`, so code unpacks it with `if let Some(text)`. The events come from `stream.try_next().await?` in a `while let` loop. Once the loop ends, `stream.final_message().await?` supplies the whole message, including `message.usage.output_tokens`.

```rust
let mut stream = client.messages().create_stream(params).accumulate().await?;
while let Some(event) = stream.try_next().await? {
    if let Some(text) = event.text_delta() {
        print!("{text}");
    }
}
let message = stream.final_message().await?;
println!("\n{} output tokens", message.usage.output_tokens);
```